**Getting from a server to a tool call by keyboard**

To run a tool in the terminal MCP Inspector, you pick a server, reach the right tab, highlight an entry and activate it. Picking a server, stepping through entries and scrolling details all use the `Up`/`Down` arrows, which act on whichever pane is focused. Changing tabs takes the tab's letter, or the `Left`/`Right` arrows once the tab bar is focused. Selecting an item, executing a tool and fetching a resource are done with `Enter`. Focus itself travels through server list, tab bar, list and details, and in the MCP Inspector TUI that is the job of `Tab` / `Shift+Tab`.